Jon Blackwell, Manager of Business Systems at HubSpot, told teams beginning with Claude Cowork, "Don't skip the setup." Blackwell's list of upfront work was to establish connections, identify relevant pre-built skills, configure settings that fit the workflow, and build out a thorough personal context file. The rationale given in Anthropic's Q&A was that the more context Claude has, the more useful its outputs will be. Blackwell suggested thinking of it "less like configuring software and more like onboarding a new teammate."